**Plan mode (Claude Code)**

Plan mode is one of Claude Code's permission modes, the settings that define a session's baseline approval behavior, and its value is `plan`. In this mode Claude researches and proposes changes. It can read, search, and run exploration commands, and it then presents a plan for your approval before it starts the work.